**Which token should my MCP server use while I record conversations for a preserved-thinking replay? Production's is easiest.**

Use a test-scoped token, and rotate it once you're done. With the MCP connector, the server's `authorization_token` sits in the request body, so it ends up in your capture. The replay probe, `drop_block_probe.py`, sends it to the Claude API exactly as your harness did. That is because the connector's tools are part of what the preserved-thinking check compares: on models such as Claude Sonnet 5.5, each `thinking` block's `signature` records the tool set that produced it. A production token would therefore live in your capture files and be reused on every replay. The `x-api-key` and `Authorization` headers are different: leave them out of captures entirely.